**How to run a command with the Anthropic Sandbox Runtime library and find its violations**

1. Import `SandboxManager` and the `SandboxRuntimeConfig` type from `@anthropic-ai/sandbox-runtime`, build a config, and call `await SandboxManager.initialize(config)`, which starts the proxy servers.

2. Choose an attribution key. Violations seen while a wrapped command runs, namely seatbelt log lines, seccomp events and proxy denies, are stored under this key. With no option set, the key is the wrapped string. The project's README recommends an opaque `commandId` per invocation, such as a tool-use id. Keys compare on their first 100 characters only, so two long commands with the same prefix would be charged with each other's violations, and rerunning identical text would pick up the previous run's events.

3. Add `commandText` when what executes is not the command the invocation stands for, as with an assembled `source <snapshot> && eval '<cmd>'`. That text is what `ignoreViolations` command patterns are matched against and what a violation reports as its `command`.

4. Wrap, with both options in the fifth argument, then run and annotate:

```typescript
const wrapped = await SandboxManager.wrapWithSandbox(
  assembledCommand, // what actually runs
  undefined,
  undefined,
  undefined,
  { commandId: invocationId, commandText: rawCommand },
)
const child = spawn(wrapped, { shell: true, stdio: 'inherit' })
// ... once the run's stderr text is in hand ...
const annotated = SandboxManager.annotateStderrWithSandboxFailures(
  invocationId,
  stderr,
)
```

5. Look violations up with the identical non-empty string, through either `annotateStderrWithSandboxFailures(key, stderr)` or `getViolationsForCommand(key)`. An empty `commandId` is treated as absent, and the command becomes the key.

6. Call `await SandboxManager.reset()` after the child exits if you want explicit cleanup. The step can be skipped because process exit cleans up automatically.